**Tracing a turn: computer, browser, computer**

Picture a turn in which Claude sends three calls: a desktop click, a browser action, and a desktop keystroke. The click fails. The keystroke is skipped, since it is a later call to the same toolset, while the browser action is not. That is the tool runner's rule when the beta browser and computer toolsets (Python and TypeScript SDKs) share a request. A custom loop reproduces it by recording failures separately for each toolset every turn and answering skipped calls with that toolset's own text.